**Allowed websites in the Claude Tag GitLab connector**

Allowed websites is a field of the GitLab connector form in Claude Tag, and it comes preset to `gitlab.com`. An organization that runs self-managed GitLab has one more step: the admin switches to the form's **Advanced** tab and adds the hostname of the instance under **Allowed websites**. After that, clicking **Connect** saves the connector with the token and hostname.